**Signing a member out from the command line**

To sign a member out of Claude from a shell, no JSON payload is needed: the User ID goes in the URL and the request is sent with `Content-Length: 0`. The `anthropic-beta` header cannot be dropped, while `anthropic-version` may be left off.

```bash
curl https://api.anthropic.com/v1/organizations/users/$USER_ID/sign_out \
    -X POST \
    -H 'Content-Length: 0' \
    -H 'anthropic-version: 2026-10-21' \
    -H 'anthropic-beta: admin-user-sign-out-2026-10-08' \
    -H "Authorization: Bearer $ANTHROPIC_API_KEY"
```

The command calls Sign Out User, a Claude API endpoint that Claude Enterprise organizations can use in beta.